Create Bundle, the beta Claude Tag API endpoint, can be called with curl using four headers and a body that holds only `display_name`. The call below creates a Bundle, a named set of access that Claude can use in a Slack channel or workspace. The new Bundle grants nothing and is not attached to anything.

```bash
curl https://api.anthropic.com/v1/organizations/claude_tag/bundles \
    -H 'Content-Type: application/json' \
    -H 'anthropic-version: 2026-10-21' \
    -H 'anthropic-beta: experimental-claude-tag-2026-10-21' \
    -H "Authorization: Bearer $ANTHROPIC_API_KEY" \
    -d '{
          "display_name": "display_name"
        }'
```